The revenue and expense table templates in Task 2 (Financial Modeling) of Anthropic's initiating-coverage skill place years in columns and line items in rows. Four historical years carry the suffix "A" and five projected years that follow carry the suffix "E". The header row reads:

```
                        2021A   2022A   2023A   2024A   2025E   2026E   2027E   2028E   2029E
```

The skill ships in the equity-research plugin of the `anthropics/financial-services` GitHub repository.